**How can I see what Claude Code's auto mode assumes about my environment out of the box?**

Run this command:

```bash
claude auto-mode defaults
```

It prints the default environment entries for the classifier that reviews tool calls in auto mode, and they come in three kinds. Context slots describe your organization, your stack, and your security posture, so the classifier interprets its other rules in light of your setup. Trust slots name the things the classifier regards as inside your boundary, such as source control and cloud buckets. Sensitivity slots name the things the protective rules handle as high-risk, such as production hosts. You supply your own values for these slots in the `autoMode.environment` setting.